To keep anything from being booked twice, Numbers Game retains a record of what was booked, and the only other thing it keeps is the accounting firm's setup. Square customers, orders and payments are handled differently: they are read at the user's request and passed to Claude, without being stored by Numbers Game. These statements are made in the Claude marketplace listing for the NumbersGame MCP Square plugin, also called Numbers Game – Square.